**Honestly I just want to fire a tool call the second the fingerprints line up. Any reason to hold off when switching our Claude Enterprise MCP tunnel's CA?**

Yes, there's a wait between the two. Once an Owner confirms that the install's certificate authority (CA) fingerprint matches the CA that setup added, let the rollout finish everywhere. On Helm, wait until no old pod is left. On Docker Compose, wait until each added host has the new server certificate copied from the first host. Only then test the tunnel with a tool call. A pass on that test is what clears you to revoke the old CA, and revocation makes requests fail immediately on any install still using it. Research preview tunnels need release 3.0.0 or later.